# Anthropic's Business Associate Agreement for Commercial Customers

Anthropic offers a Business Associate Agreement (BAA) for the commercial services it has made HIPAA-ready. Examples of those services include the first-party (1P) API, Claude in Microsoft Foundry, and Claude Enterprise plans. Customers who use them under the BAA accept certain configuration requirements, along with limits on which features and integrations they can use.

Coverage is never automatic on Claude Enterprise. A standard Enterprise plan carries no BAA coverage until the organization's Primary Owner acts. The Primary Owner opens the organization settings, goes to "Data and privacy," activates HIPAA compliance, and accepts the BAA. The agreement can be accepted directly during that activation.

The first-party API follows a different route. Before an organization uses the 1P API with protected health information (PHI), its Primary Owner signs a BAA and then asks the organization's Anthropic contact, or the Sales team, to turn that use on. Even then, only some API features fall under the agreement. The Implementation Guide for Anthropic's HIPAA-ready offering gives the full list of eligible and non-eligible features.

Two limits define the reach of the agreement. First, it applies to one organization only, the one that accepted it. Second, it leaves out certain features, among them Claude Console, Cowork in the cloud, and features currently in beta such as Claude in Office, Claude Design, Claude Slides, and Claude Docs.